# Reference: the Requests and Inventory tabs in Claude's Plugins & skills settings

On Claude Team and Enterprise plans, Organization settings > Plugins & skills has one tab for submissions to the organization library and another for the items that already exist.

| | "Requests" tab | "Inventory" tab |
| --- | --- | --- |
| **Contains** | Skill and plugin submissions | Every approved item, plus skills and plugins that users created or shared |
| **Used for** | Reviewing a submission | Managing items and their access |

## Requests

A row tells you who submitted the item, whether it is a skill or a plugin, how its security scan turned out, and what its status is. Inside a request you find the proposed way of offering the item, the scan result, all of its files, and, for an update, the changes since the currently published version. As many as three possible duplicates can be listed, each with a reason and a link.

Items published by the reviewers themselves (Owners, and people whose role has Libraries set to "Can manage") don't go through review. Clicking "Publish to org" places such an item in the library immediately, or, on Enterprise plans with Skill and plugin security scanning on, as soon as it passes the scan.

## Inventory

To limit the list to your organization's items, set the **Source** filter to "Your organization." The menu button at the end of each row offers these actions:

- View details and files
- View version history
- Pick an offering under Default access: Available to install, Installed by default, Not available, or Required
- Set access for specific groups under "Group access…"
- Copy a link to share with users